A streamed token count, which is in beta, is the alternative that Anthropic's Dec 21, 2026 changelog entry names for apps that stream Claude's thinking to show progress. Such an app can display the count instead. The suggestion accompanies a change on Claude Opus 5.6 and Claude Sonnet 5.6, where summaries of Claude's thinking no longer stream.